Noor is crawling her company's help center with a Claude agent, and the list of page addresses found so far is the point of the job. When the conversation is condensed, she wants to say what the summary must hold on to.

In the Anthropic TypeScript SDK's tool runner, `runner.compactBeforeNextTurn()` schedules a compaction, which replaces the history with a summary. It needs the `compact-2026-09-04` beta in `betas`. The method accepts the same config as the `compaction` param of `messages.create()`, so Noor can supply her own summarization instructions:

```ts
runner.compactBeforeNextTurn({ type: 'summarize', instructions: 'Keep the page URLs found so far.' });
```

Calls do not stack up. If another part of Noor's loop calls `compactBeforeNextTurn()` again before the compaction has run, the newer call replaces the pending one.